# Pull request: dispatcher, click targets and screenshots for browser use

**Scope.** Adds Python handlers for five members (operations) of Claude's browser use tool, `browser_toolset_20260801`, used with `claude-opus-5-6`. `navigate`, `read_page`, `type_text` and `capture_screenshot` are our own helper functions.

```python
def click(target):
    if target["type"] == "ref":
        return f"clicked {target['ref']}"
    return f"clicked at ({target['x']}, {target['y']})"


def handle_browser_action(name, tool_input):
    if name == "navigate":
        return navigate(tool_input["url"])
    elif name == "read_page":
        return read_page()
    elif name == "left_click":
        return click(tool_input["target"])
    elif name == "type":
        return type_text(tool_input["text"])
    elif name == "screenshot":
        return capture_screenshot()
    raise ValueError(f"Unknown or unimplemented member: {name}")
```

**Notes for reviewers.**

- Each branch reads its member's own parameter: `url`, `target` or `text`. Any other member raises `ValueError`, which the loop that runs the turn's calls catches and converts into an `is_error` result.
- `click` is still a stub, but it already branches on both target kinds. A `"ref"` target names an element reference obtained from `read_page` or `find`; the other kind is a viewport coordinate in `x` and `y`.
- `capture_screenshot` differs from the other four in that it returns no text. It captures the viewport and returns a content list holding `{"type": "image", "source": {"type": "base64", "media_type": "image/png", "data": ...}}`.

**Why the return values matter.** What these handlers produce is what the model reads. From page text, accessibility trees, screenshots and tab state, `claude-opus-5-6` either issues further member calls or, when it needs nothing more, writes its text answer to the user.